**Code review: a Python settings module for Claude Fable 5**

The change under review adds these constants to a service that calls the Claude API:

```python
MODEL_ID = "claude-fable-5"
INPUT_USD_PER_MTOK = 10
OUTPUT_USD_PER_MTOK = 50
CACHE_READ_FRACTION = 0.10  # used for every model
SHUTDOWN_DATE = "2027-06-09"
```

**`MODEL_ID`.** The string is correct for the Claude API. It would not carry over to Amazon Bedrock, where the ID is `anthropic.claude-fable-5`. Before anyone edits this line, they should read the Claude Platform page "Model IDs and versioning" (platform.claude.com/docs/en/about-claude/models/model-ids-and-versions), which describes how IDs, aliases and pinned snapshots work.

**Price constants.** $10 for input and $50 for output per million tokens (MTok) match Claude Fable 5's base prices. The comment on `CACHE_READ_FRACTION` is wrong, because the price of a prompt cache read differs by model. Claude Fable 5 charges $1 per MTok, which is 10% of its input price, while Claude Fable 5.2 charges 2.5% and Claude Opus 5.6 charges 5%. Key this value by model. Add a link to the Pricing page at platform.claude.com/docs/en/about-claude/pricing, the complete price list, which also carries prompt caching rates and batch discounts.

**`SHUTDOWN_DATE`.** The name overstates what Anthropic has committed to. Claude Fable 5 is Active (legacy), and its retirement comes not sooner than June 9, 2027, so the date is a lower bound. Rename the constant `EARLIEST_RETIREMENT` and cite "Model deprecations" (platform.claude.com/docs/en/about-claude/model-deprecations), where every Claude model's lifecycle status and retirement commitment is listed.